A craft beer app lists 12,000 breweries and wants a one-off sweep to learn which have announced new taprooms. The developer's plan is a loop of single requests left running over a weekend, since he assumes bulk jobs cannot look things up online.

They can. The Claude Message Batches API accepts requests that include the web search tool, which lets Claude pull in current web content. Each search call in a batch has the same price as in a regular Messages API request, and on the Claude API that price is $10 USD per 1,000 searches plus standard token costs.

Timing is the thing to plan for. The Batches API throttles web search requests for each organization in order to protect shared capacity, so a large batch with many searches might take longer to complete. His schedule should leave room for that.